**How long WebFetch caches a page in Claude Code**

A page fetched by Claude Code's WebFetch tool stays cached for 15 minutes unless you choose a different lifetime. That default equals `900000` milliseconds, and the environment variable that changes it is `CLAUDE_CODE_WEBFETCH_CACHE_TTL_MS`. For a 30-minute cache:

```bash
export CLAUDE_CODE_WEBFETCH_CACHE_TTL_MS="1800000"
claude
```

Setting `0` does not switch caching off. Like a decimal or any spelling other than plain digits, it keeps the 15-minute default. If you change the variable in a settings `env` block while a session is running, the new value waits until `claude` is launched again, since it is read only once per launch.